A podcaster picked an obvious handle for her Telegram bot, and she worries that replying to every stranger with a code will only attract spam.

In the Telegram plugin for Claude Code, the `dmPolicy` setting decides how direct messages from senders not on the allowlist are handled. It has three values:

- `pairing`, the default, replies with a pairing code and drops the message.
- `allowlist` drops the message silently and sends no reply, which is useful when the bot's username is guessable and pairing replies would draw spam.
- `disabled` drops everything, including messages from allowlisted users and from groups.

Her case fits the second value:

```
/telegram:access policy allowlist
```

Choosing `disabled` would also cut off her own allowlisted account.